The `auth` argument of `client.beta.vaults.credentials.update` (Python SDK) carries the new tokens when you rotate an `mcp_oauth` credential in a Claude Managed Agents vault (beta). `type`, `access_token` and `expires_at` are top-level keys, whereas `refresh_token` goes inside a nested `refresh` object. The credential ID is the first positional argument, and `vault_id` and `auth` are keywords.

```python
client.beta.vaults.credentials.update(
    credential.id,
    vault_id=vault.id,
    auth={
        "type": "mcp_oauth",
        "access_token": "xoxp-new-...",
        "expires_at": "2099-12-31T23:59:59Z",
        "refresh": {"refresh_token": "xoxe-1-new-..."},
    },
)
```